Garage bands visit a naming site that fills a carousel with suggestions, one slide per completion. After the developer points the site's OpenAI Python SDK client at `claude-sonnet-5-6`, the carousel holds one slide.

This is how OpenAI SDK compatibility works. In Anthropic's layer for testing the Claude API with an OpenAI SDK, `choices[]` always has a length of 1, so alternative completions never arrive. Raising `n` does not help: it must be exactly 1, and any other value returns a 400 error. The site can request a list in the prompt and split the single reply.

```python
import os
from openai import OpenAI

client = OpenAI(
    api_key=os.environ.get("ANTHROPIC_API_KEY"),
    base_url="https://api.anthropic.com/v1/",
)
response = client.chat.completions.create(
    model="claude-sonnet-5-6",
    messages=[{"role": "user", "content": "Five surf-rock band names, one per line."}],
)
names = response.choices[0].message.content.splitlines()
```